Claude Code dynamic workflows is a capability in Claude Enterprise custom roles that gives access to dynamic workflows in Claude Code. Dynamic workflows let Claude run large engineering tasks from start to finish in a single session, for example migrations, audits, and codebase-wide bug hunts. These runs can last for hours, and they use more tokens than a typical session.